**I've just installed the Dropbox plugin for Claude. Am I right that I can simply type normal sentences, even for a cleanup job where I want to be asked before anything is deleted?**

Yes. The Dropbox plugin's listing in the Claude plugin marketplace says to ask in plain language, and one of its five examples is that kind of cleanup:

- "Find the Q4 planning deck in Dropbox."
- "Summarize this Dropbox file and tell me when it was last modified."
- "Create a shared link for the Launch folder."
- "Create a Dropbox file request for vendor invoices."
- "Review duplicate exports in this folder and ask before deleting anything."

In the last example, the instruction to ask before deleting is written into the request itself.